# Worked example: checking an equation solved with Claude

Handling equations and carrying out calculations are both within the abilities of Claude, the AI model from Anthropic. For results that are mission-critical (the work depends on them being correct) or that come from a complex calculation, Anthropic says to verify them by manual methods or with specialized mathematical software. This example applies that advice.

**The problem.** A workshop owner pays a fixed $1,200 per month, spends $15 to make each unit and sells each unit for $40. She wants the number of units x at which revenue equals cost, and she gives Claude this equation:

40x = 1,200 + 15x

Suppose that the answer she receives is x = 48.

**Deciding whether to verify.** The equation is not complex. She intends to base her production plan on the answer, however, and she regards it as mission-critical. One of the two conditions is sufficient, so she verifies the figure.

**The manual check.** She substitutes 48 into each side with pencil and paper:

- The left side is 40 × 48 = 1,920.
- The right side is 1,200 + 15 × 48 = 1,200 + 720 = 1,920.

The two sides match, which confirms x = 48.

**A harder version.** Had she asked Claude to work through a system of many interdependent equations, the calculation would be complex, and that alone would call for verification regardless of the stakes. She could again check by hand, or she could enter the same equations into specialized mathematical software and compare its output with Claude's result. Both approaches satisfy Anthropic's recommendation for confirming a calculation that Claude has performed.